**A coworker told me to click "View output logs" when Claude Code won't finish starting in VS Code, but I have no such link. Where is it, and what should go in a bug report?**

**View output logs** was the label before Claude Code VS Code extension v2.1.334. The link under the conversation's error is now **Show logs**. You can also run **Claude Code: Show Logs** from the Command Palette. The logs show how far Claude Code got before the startup timeout, which happens when the launched process doesn't report in time that it's ready and the extension stops it.

When reporting the problem at https://github.com/anthropics/claude-code/issues, find the `Subprocess initialization` line in the logs and include the entries around it.